**Why does the model × effort search for Claude make me pay for a repeat run before accepting a narrow pass? Feels wasteful.**

Because a narrow pass may be luck, and a false pass is the expensive error. The search walks a grid of model tiers and effort levels; a cell that clears the pre-registered quality floor becomes the incumbent, and its cost prunes pricier cells. The promotion rule says that a cell whose margin over the floor is inside the noise bar (the swing across repeat runs) gets a second run first. In a measured frontier-hard migration, the entry tier's medium-effort cell cleared the floor by one point. That identical configuration later scored as low as 6 of 20. Promote on one lucky run and you may prune the true winner.